Want less thinking from Claude Sonnet 5.6? Its Anthropic prompting guide covers reducing thinking. Other thinking questions lead to other guides. Calibrating effort and thinking depth is covered for Claude Opus 4.8 and Claude Sonnet 5. Prompts originally written for thinking disabled are addressed for Claude Opus 5.5, and running without up-front thinking for Claude Sonnet 5.5. Passing thinking blocks back unchanged belongs to "Prompting Claude Fable 5.1," which also applies to Claude Mythos 5.1.